# Five mistaken beliefs about offering ZDR on Claude to your customers

**"Every company can pass ZDR along."** Only some companies can offer zero data retention (ZDR) to their customers, called end customers, and only on certain models. In promptable offerings, the company has to accept terms and check eligibility. When the product's users can't direct or prompt the model, the first question is whether the terms are needed at all.

**"A user profile makes a customer eligible."** It doesn't. On the models your terms cover, ZDR goes only to eligible business customers, and some end customers won't qualify. If an end customer serves Claude to customers of its own, just its internal use can get ZDR.

**"A later date from Anthropic postpones everything."** ZDR is offered to eligible end customers whose requests run on models that require data retention, and setup normally comes before the offer. If Anthropic gave you a later date for one specific model, that date is the setup deadline for that model. The terms might still need accepting earlier.

**"One acceptance covers all linked organizations."** Accepting once in an organization on the Claude API covers the organizations linked in Anthropic's Verification Portal that are set to **Customer use**. HIPAA-ready organizations are excluded.

**"A linked AWS account skips the access request."** On Amazon Bedrock, an account without ZDR begins by requesting access in AWS, whether or not it's linked in the Verification Portal. The accounts that need no opt-in are those that already have ZDR. For those, you check which end customers are eligible, move all other traffic to an account without ZDR, then check the models and set the retention mode.